**Q: I've been assuming any Google Drive permission can expire, so I can give `anyone` access with an end date. True?**

No. The Google Drive API v3 reference in the google-drive-api skill (Anthropic's claude-tag-plugins repository) says `expirationTime`, an RFC 3339 timestamp, is settable on `user` or `group` permissions whose role is not `owner`. That leaves out the other two values of `type`, which are `domain` and `anyone`.

The full set of `type` values is `user`, `group`, `domain` and `anyone`. The `role` values are `owner`, `organizer`, `fileOrganizer`, `writer`, `commenter` and `reader`. Ownership has its own rule as well: transferring it requires both the `transferOwnership=true` param and `role=owner`.